The Files API is storage on the Claude Platform for the documents an agent reads and writes. A developer uploads a PDF or spreadsheet once and then references it by ID in later requests instead of re-sending it. When the agent creates files, the developer downloads them through the same API. Anthropic announced the Files API as generally available together with computer use and the Skills API.